**Q: We generate one big regex of alternated URL paths for a Claude Tag domain entry. I remember the cap being about a thousand characters. Correct?**

Close, but the unit is bytes. Each pattern in a Claude Tag domain entry's `path_patterns` list must be 1 to 1,024 bytes long, so an empty pattern is also invalid. Non-ASCII characters can take more than one byte each, which means a character count can understate the size.

A pattern outside that range makes the Claude Tag API return `400` with no error code. Because `path_patterns` holds up to 100 RE2 regular expressions and a request needs to fit only one of them, you can split a long alternation into several shorter patterns, such as `^/docs/`. The API is in beta for Claude Enterprise organizations only.